A ceramics supplier wants an agent to recalculate glaze recipes in a spreadsheet. The developer's prompt says "fix the numbers in place", and the agent can't save over the attached file.

On a self-hosted Claude Managed Agents server, where the Files API is in preview, sandboxes use one directory for incoming files and another for outgoing ones. A file attached as a session resource appears under `/mnt/session/uploads`, and it is read-only there, so it can't be edited in place. Anything the agent writes under `/mnt/session/outputs` can be downloaded by clients.

The fix is to ask for a corrected copy: the agent reads the original from `/mnt/session/uploads` and writes the new spreadsheet under `/mnt/session/outputs`. The server tells the agent about the outputs directory itself. Both directories depend on file copying, which starts with the Files API on Docker Compose and is turned on separately on Kubernetes.